A developer who wants one of their own pull requests reviewed and fixed locally can do that from Claude Code by running `/ship`. This differs from Claude Ship's GitHub agents, which are Code Review, PR Steward, and Claude Approvals and which an administrator sets up in organization settings on Team and Enterprise plans. Even after an organization turns those agents off, `/ship` stays on until it is turned off separately.